**My ZIP is only 80 MB, so am I under the limit?**

*It unpacks to roughly 260 MB across 6,200 files. I assumed only the compressed size mattered.*

That upload is over two limits of the Claude Enterprise Plugins API. The 80 MB request fits within the 200 MB cap on the request body, but the uncompressed files have their own 200 MB total, which 260 MB exceeds. An upload can also hold no more than 5,000 files.

A fourth limit concerns the destination: a marketplace holds up to 1,000 plugins, and plugins that the API does not list count toward that number.

Anthropic can raise the file-count limit and the plugins-per-marketplace limit. To get under the uncompressed total, remove or shrink files.